In a logistics company's monorepo, four folders each contain something that could be called a helper file. An engineer using the team's review bot types "Review my helper file", and that phrase could point to any of them.

The bot is built on the Claude API with the text editor tool, `str_replace_based_edit_tool`, whose commands such as `view` take a `path` naming the file. Prompts for this tool should state file paths clearly when needed, and this matters most when the work involves multiple files or files in different directories.

"Can you check my utils/helpers.py file for any performance issues?" is the stronger request. It gives the directory and the filename, and it also says what the review should look for. The bot's developer could add a path picker to the request form so that the full relative path goes into the prompt text.